`$client->beta->files->download()` fetches the content of a Managed Agents session file in the Claude PHP SDK. Its argument is a file ID, which comes from an entry returned by the beta method `$client->beta->files->list()`. The downloaded content can be handed to PHP's `file_put_contents` to store it on disk. This example saves the first listed file as `output.txt`.

```php
$files = $client->beta->files->list(
    scopeID: 'sesn_abc123',
    betas: ['managed-agents-2026-04-01'],
);
$content = $client->beta->files->download($files->data[0]->id);
file_put_contents('output.txt', $content);
```